**Q: `MCPServerName` in Go for Claude Managed Agents: hostname, full URL, or something else?**

Something else. It is the label you chose in the `Name` field when you declared the server in the agent's `MCPServers` slice. An MCP toolset is the `Tools` entry that gives the agent an MCP (Model Context Protocol) server's tools, and `MCPServerName` tells it which declared server to use. Both pieces sit in `anthropic.BetaAgentNewParams`:

```go
MCPServers: []anthropic.BetaManagedAgentsURLMCPServerParams{{
    Name: "github",
    URL:  "https://api.githubcopilot.com/mcp/",
}},
Tools: []anthropic.BetaAgentNewParamsToolUnion{
    {
        OfMCPToolset: &anthropic.BetaManagedAgentsMCPToolsetParams{
            MCPServerName: "github",
        },
    },
},
```

Here the string `"github"` appears twice, once to name the server and once to point the toolset at it. The URL is written only in `MCPServers`.